"Control", in the Anthropic Terraform project's Individual Contributor License Agreement (CLA) v2.2, can mean any of three things: (i) the direct or indirect power to cause the direction or management of an entity, whether by contract or otherwise, (ii) ownership of fifty percent (50%) or more of the outstanding shares, or (iii) beneficial ownership of the entity. The definition is used to decide which related legal entities are treated as a single Contributor.